**A pinned `tools` array defines the whole toolset**

The `tools` array on an `mcp_toolset` (the Messages API entry that configures one Model Context Protocol server's tools) supplies the toolset's exact contents. The MCP connector doesn't query that server for its tools, so no `mcp_tool_listing` block appears for it. `default_config` and `configs` are still applied. The field is in beta and needs `mcp-client-2026-09-15` or `mcp-client-2026-11-21`.

```json
{
  "type": "mcp_toolset",
  "mcp_server_name": "example-mcp",
  "default_config": { "enabled": false },
  "configs": { "echo": { "enabled": true } },
  "tools": [
    {
      "name": "echo",
      "description": "Returns the text it receives.",
      "input_schema": {
        "type": "object",
        "properties": { "text": { "type": "string" } },
        "required": ["text"]
      }
    }
  ]
}
```